**Q: My understanding is that invalidity mode in /claim-chart covers only anticipation and obviousness. Correct?**

It covers more. In invalidity mode, the `/claim-chart` skill in Anthropic's claude-for-legal repository also tells Claude to flag §101, citing *Alice Corp. Pty. Ltd. v. CLS Bank Int'l*, 573 U.S. 208 (2014), and *Mayo Collaborative Servs. v. Prometheus Labs., Inc.*, 566 U.S. 66 (2012). Three parts of §112 are flagged too: ¶ 1 written description and enablement (*Amgen Inc. v. Sanofi*, 598 U.S. 594 (2023)), ¶ 2 definiteness (*Nautilus*), and ¶ 6 means-plus-function structure. Unenforceability grounds appear as attorney-only flags: inequitable conduct, prosecution laches and assignor/licensee estoppel.